A Slack workspace keeps its Claude Tag settings after Terraform destroys the workspace resource, so wiping them takes a separate apply beforehand. Expect that earlier apply to possibly switch Claude on or off for the whole workspace, and expect it to fail if the workspace is on a restricted runner pool. The change to apply first, on `anthropic_beta_claude_tag_slack_workspace`, is the empty value `settings = {}`. This holds for the beta Claude Tag API, open only to Claude Enterprise organizations.